Hard isolation between the tenants of a product built on Claude's Skills API comes from where their custom Agent Skills are uploaded. Before designing the layout, check two things. The first is tenant count: the default ceiling is 1,000 isolation units per organization, and the account team handles anything beyond that. The second is platform: Claude Platform on AWS and Claude Models on Google Cloud (Anthropic managed) put access under cloud IAM, whose rules need reading first. The isolation unit in question is the workspace, and a multitenant platform creates a separate one for each tenant.